Ricardo's team pinned an older release of their MCP debugging tool a while ago and never upgraded. Reading up on its token handling and bind rules, he wants to know whether what he reads applies to their version and how long they can stay put.

The MCP Inspector's security notes, covering the web backend, Docker, secret storage, stdio servers and the mcpdo daemon, describe v2. Ricardo shouldn't assume a 1.x install behaves the same way. The Inspector 1.x line now gets security fixes only, and it reaches end of life on January 1, 2027. If his team is on 1.x, they need to plan a move to v2 before that date, and they should expect nothing beyond security fixes on 1.x in the meantime.